A language coach plays listening exercises from her browser while showing her screen. Her platform's developer wants a small speaker icon that lights up when the sound from that screen is on and dims when it is off. The platform is built with the Zoom Video SDK for Web.

The event to listen for is `share-audio-change`. It fires when the share audio state changes, and its payload is `{ state: 'on' | 'off' }`. Share audio is the system or tab sound sent with a screen share that was started with `audio: true`.

```javascript
client.on('share-audio-change', (payload) => {
  console.log('Share audio:', payload.state);
});
```

The values are lowercase `'on'` and `'off'`. They differ from those of `active-share-change`, whose `state` field holds `'Active'` or `'Inactive'` and describes whether someone has started or stopped sharing.